The common interceptor sidecar runtime is a deliverable planned by the Model Context Protocol (MCP) Interceptors Working Group. It is meant to let platform teams deploy interceptors without modifying individual MCP servers. An interceptor is a proposed MCP primitive that either validates context with a pass/fail decision (a validator) or transforms a context payload (a mutator). The group's charter of 2026-04-21 counts this runtime as a success criterion, and it gave the work item the status Ideating.